**Q: I'd like to tag each Claude API log line with its workspace. We authenticate with an access token in some places, and a few calls go to the default workspace, so I'm guessing those can't be tagged?**

A: Both cases can be tagged. Read the `anthropic-workspace-id` response header, which was added to the Claude API on August 11, 2026. Its value is the ID of the workspace that the request's credential resolved to, and the ID begins with the prefix `wrkspc_`. The credential can be an API key or an access token. The header also covers your organization's default workspace, so a request that resolves there carries the default workspace's ID. Copy the header value into your log line when the response arrives.